Imagine a five-turn Claude conversation in which each assistant reply contains reasoning in a `thinking` block. On some models, all of that earlier reasoning takes up input tokens in the next request, on top of whatever thinking belongs to the current assistant turn. These are the models that keep thinking from all prior turns, as opposed to those that keep just the last turn and have older blocks stripped by the API. To see the resulting estimate, pass the whole conversation, thinking included, to `messages/count_tokens` with that model's ID.